**What a `chat` helper returns in tool-enabled Claude code**

A `chat` helper is the application function that wraps `client.messages.create` in the Anthropic Python SDK. For tool-enabled conversations with Claude on Google Cloud's Vertex AI, it should return the full message that the call produces instead of only the text. Doing so preserves all the information Claude provides, which matters because a response can include tool use blocks (requests to run a function) alongside text. With `params` holding the request parameters, the helper ends like this:

```python
message = client.messages.create(**params)
return message
```